Monitoring, in the enterprise lifecycle of Agent Skills for Claude, consists of three activities after deployment: tracking usage patterns, collecting feedback from users, and rerunning evaluations periodically. The reruns exist to detect drift or regressions, which can appear as workflows and models evolve. For the usage part, the Skills API currently has no analytics, so tracking which Skills are included in requests relies on application-level logging.